**Product specs in a Project, documentation and analysis in Skills**

Product work with Claude can need two things at once: specs and user research that stay in view, and methods for writing technical documentation and analyzing user feedback data. Anthropic's suggested arrangement puts the specs and research in a project named "Product Development" and packages the two methods as Skills. The case illustrates the advice in "Skills explained," published March 5, 2026, to combine Projects and Skills when persistent context and specialized capabilities are both wanted.